An IT team does not have to brief Claude again for every help request. A single message posted one time in the help channel is enough to get threaded answers to new requests, questions about missing details and handoffs of unresolved items to the owner. That message should name the owner and the location of the policies whenever the channel's past messages don't reveal them. This one-time instruction is how Claude Tag is assigned the job.